**Making a plugin command configurable**

When a Claude Code plugin command should act according to a project's configuration, its steps can begin by looking for a settings file such as `.claude/my-plugin.local.md`. The command then opens that file with the Read tool, extracts settings from the YAML frontmatter and applies them to its processing logic. In its own frontmatter it declares `allowed-tools: ["Read", "Bash"]`. Anthropic's `plugin-settings` skill illustrates this with an example titled "Process Command".